The claude-desktop-buddy firmware, which runs Anthropic's desk pet for the Claude desktop apps, includes eighteen ASCII pets. Each has seven animations: sleep, idle, busy, attention, celebrate, dizzy and heart. Choosing Menu → "next pet" cycles through the pets with a counter. The choice persists to NVS, the storage that also backs the firmware's stats and settings.